**If I toggle Check files off and on again in Inference hooks, does everything come back as it was?**

Not quite. **Check files**, part of the file checks beta in Claude Enterprise Inference hooks, is off by default. When on, it sends your AI security server a file frame (a verdict request for a file) for each file that a file check covers, then waits for the verdict. Some uploads aren't covered.

Switching it off has two side effects: **Send file content**, which adds the whole file to frames, turns off too, and your file size limit stops applying. When you re-enable **Check files**, **Send file content** remains off until you turn it on again yourself.